Noor just joined an operations team at a Claude Enterprise organization. She has an API key and a role ID, and she wants a quick check from the shell without installing any library or writing a program.

A single curl command against the Claude API's Get RBAC Role endpoint is enough. The role ID goes at the end of the URL, and the API key travels in the `Authorization` header as a Bearer token, meaning the word `Bearer` followed by the key. Noor sets the environment variables `RBAC_ROLE_ID` and `ANTHROPIC_API_KEY`, then runs:

```bash
curl https://api.anthropic.com/v1/organizations/rbac_roles/$RBAC_ROLE_ID \
    -H 'anthropic-version: 2026-10-21' \
    -H "Authorization: Bearer $ANTHROPIC_API_KEY"
```

The `anthropic-version` header is optional. A successful call returns HTTP 200 with an `RBACRole` object. The RBAC Roles API is offered only to Claude Enterprise organizations.